**Proving to Anthropic that an AWS account is yours**

"How will Anthropic know this account belongs to us?" asks a developer at an event ticketing startup. The startup serves Claude to venues through Amazon Bedrock and wants to let them control where retained conversations are stored. He has been collecting screenshots of the AWS console as evidence.

The application to become an Enterprise Frontier Safeguards (EFS) platform handles this through outbound identity federation, which lets AWS confirm the account's ownership to Anthropic. Turning it on is the first step, run in the account meant for customers' traffic with AWS CLI 2.42.0 or later:

```bash
aws iam enable-outbound-web-identity-federation
```

The applicant also needs an AWS role whose permissions include `sts:GetWebIdentityToken` and `sts:TagGetWebIdentityToken`. The application itself is started afterwards with a separate Bedrock command.